# Worked example: specifying a landing page for Claude Sonnet 5

A developer needs a desktop landing page for a supplement brand and gives Claude Sonnet 5 an open-ended brief. The result arrives in the model's default visual style, which Claude Sonnet 5 might fall into when a design brief leaves the look unspecified. The developer replies "make it clean and minimal." A generic instruction of this kind tends to swap one fixed palette for another, so it brings little real variety.

The second attempt replaces the vague request with a concrete spec, which is reliable because Claude Sonnet 5 carries out explicit specs precisely:

```text
Design a desktop landing page for a supplement brand called AEFRM.

Direction: cold monochrome, like a misted metallic surface.
Corners: 4px radius on cards, buttons, inputs, and media frames.
Type: square, angular sans-serif with wider letter spacing than usual.
Structure: hero, benefit grid, ingredients section, then a cta.
Buttons: flat, with hover using transition: all 160ms ease out.
Palette: #E9ECEC, #C9D2D4, #8C9A9E, #44545B, #11171B.
```

The radius line lists every element it covers. Stating scope explicitly is how you get Claude Sonnet 5 to apply an instruction broadly, just as you would write "Apply this formatting to every section, not just the first one."

To steer away from the generic patterns that users label "AI slop," the developer also adds this to the system prompt:

```text
<frontend_aesthetics>
NEVER use generic AI-generated aesthetics like overused font families (Inter, Roboto, Arial, system fonts), cliched color schemes (particularly purple gradients on white or dark backgrounds), predictable layouts and component patterns, and cookie-cutter design that lacks context-specific character. Use unique fonts, cohesive colors and themes, and animations for effects and micro-interactions.
</frontend_aesthetics>
```

A fuller treatment is available in the frontend-design skill, located in the anthropics/claude-code repository on GitHub.